# Field guide: files and templates for a Claude Code managed rollout

An administrator who deploys managed settings, the Claude Code settings an organization places on every developer's machine, meets several files with similar names. This guide says what each one is for.

**`managed-settings.json`** holds the keys you want to enforce and is the quickest way to put a policy on each machine. Its JSON shape matches `settings.json`. Before adding a key, read its entry in the settings reference to learn whether a managed source can set it.

**`managed-mcp.json`** deploys managed MCP servers. It works alongside whichever mechanism delivers your managed settings. The other way to provide managed MCP servers is the `managedMcpServers` key.

**MDM starter templates** help when policy reaches devices through a device-management tool. Templates exist for four tools: Jamf, Iru, Intune and Group Policy. They live in the MDM examples repository:

```text
https://github.com/anthropics/claude-code/tree/main/examples/mdm
```

**`settings-hipaa.json` and `README-hipaa.md`** are for organizations that have the HIPAA configuration applied. Together they show a fuller `managed-settings.json` with four areas filled in: sandboxing, a network allowlist, credential protections and local data retention. Both are in the settings examples repository:

```text
https://github.com/anthropics/claude-code/tree/main/examples/settings
```

The two addresses differ only in the last path segment: `mdm` for the Jamf, Iru, Intune and Group Policy templates, and `settings` for the HIPAA example files.